**Changing or deleting one plugin installation setting in TypeScript**

A single installation setting of an organization plugin is addressed by its target, the value that ends the path /v1/organizations/plugins/{plugin_id}/installation_settings/{target}. A POST to this path gives back a `PluginInstallationSetting`, and a DELETE gives back a `DeletedPluginInstallationSetting`. The Anthropic TypeScript SDK expects the target as the opening argument, ahead of the params object. The POST is `client.organization.plugins.installationSettings.update`, and the DELETE is named `remove` rather than `delete`.

```ts
const updated = await client.organization.plugins.installationSettings.update(target, { ...params });
const removed = await client.organization.plugins.installationSettings.remove(target, { ...params });
```